"Nothing else changes it" is a condition for running Claude Code's self-hosted Agent Proxy (public beta) in a Kubernetes pod. The proxy's images are pinned by digest. Apart from the cluster's own controllers and administrators, no workload, account, or identity that one of them can obtain can change the proxy's workload, config, Secrets, or service account. None of them can start pods or exec into pods in the proxy's namespace. The condition must hold before any key goes into a Secret.